A data analyst named Devon has Claude query the sales database with `psql` from a Cowork task. He has heard that Cowork's shell commands might stop connecting to servers with old encryption, and he plans to wait for an error before doing anything.

With PostgreSQL, that error might never come. Starting January 4, 2027, shell commands in Cowork's virtual machine might not connect to servers that support only finite field Diffie-Hellman key exchange or DSA keys. PostgreSQL clients, `psql` among them, might react differently: they might connect to such a server without encryption instead. Devon's queries could keep working over an unencrypted connection.

To prevent that, he sets the client's connection setting to this value or a stricter one:

```text
sslmode=require
```

He tells Claude to use that setting whenever it connects to the database in the task.